Agents that keep their progress and context while working seamlessly across platforms were the goal of an infrastructure effort described in Anthropic's 2026 State of AI Agents report. To make AI communication stateful and resilient, the project was adding features such as resumability, redelivery and direct sampling of large language models (LLMs), on a foundation of Model Context Protocol (MCP). The group building it was the Center for Advanced AI at Accenture.